**Q: Our LLM gateway exposes a routing alias instead of a real model name. The provider takes far more than 200K tokens, but Claude Desktop keeps summarizing around there. Why?**

The session doesn't recognize the alias. On an unrecognized model ID, such as a routing alias whose `inferenceModels` entry doesn't set `behavesAs`, a Claude Desktop session compacts near 200K tokens even when your provider accepts more. Compacting means summarizing the conversation and continuing from the summary.

If the model behind the alias accepts 1M-token requests, declare the 1M context window for it. Either set a larger context window in `inferenceModels`, or, for models discovered from the gateway, mark the model as supporting 1M tokens and set `modelPrefer1mContext`. With `supports1m` or a marked model, the gateway must accept `context-1m-2025-08-07` in the `anthropic-beta` header.